**Researching a nonpublic or experimental Claude model**

A researcher who hopes to study a model that Anthropic has not made public cannot get it by applying for free research credits. Non-standard and nonpublic model access goes only to a very limited number of pre-deployment testing partnerships. Those partnerships sit outside the External Researcher Access Program, Anthropic's credit program for high-priority AI safety and alignment research, whose participants work with the standard model suite.